The crm-autopilot skill, part of Anthropic's Small Business plugin, writes nothing to HubSpot while it walks the checklist in its deal cleanup example. Its first output is a numbered review list. Each item carries one of three labels: "Propose," "Flag only — no change" or "No action." The list ends by asking the user what to approve, worded in the example as "Approve items 1, 2, 4, 6 to write? Or specify which ones."